**I assumed any Bash command that hits its timeout in Claude Code gets killed. Is that right?**

Not always. When a Bash command reaches its timeout before finishing, Claude Code can move it to the background, where it runs asynchronously, instead of ending it. The command does stop at its timeout when background commands are turned off, which happens in two situations: you used the `CLAUDE_CODE_DISABLE_BACKGROUND_TASKS` environment variable, or you started Claude Code in bare mode. If your commands are dying at the timeout, check those two things first. The length of the timeout itself is adjustable through Claude Code's Bash timeout environment variables.